A mobile engineer named Tomás remembers Claude raising several points on the first version of his pull request. After reworking the login screen he pushed again, and this time the diff gained no new comments. He wonders whether the review ran at all.

The answer is in the title of the **Claude Code Review** check run, which Code Review in Claude Code uses to report its progress on a pull request. A title of **Code review found no issues** means the review finished and posted no findings. Because this pull request was reviewed once before, Tomás has one more place to look: the review body, which may show a count of findings that the review omitted. Reading the body tells him whether the quiet diff came with findings left out.